**I assumed Cyera's Claude sales outreach skill was purely about saving reps time. Is that the whole story?**

No, not in the view of Cyera's VP of AI, Steve Klementowski. The skill, which the cybersecurity company built from its top-performing business development representatives (BDRs), did get intros into Gmail in minutes instead of hours, so speed was part of it. Klementowski, quoted in Anthropic's Cyera case study, put quality alongside it: "It's not only a time-saving thing. It's also trying to drive quality improvements." BDRs drafted with the skill after building targeted prospect lists for upcoming events and webinar follow-ups, and the intros were meant to "memorialize the best work from the best BDRs."